Two casing conventions meet when a TRES Finance rollup rule is reviewed through GraphQL. Rule JSON as stored or returned is snake_case, for example `balance_factor`, while variable keys and nested input fields must be camelCase, for example `balanceFactor`, and never snake_case. The queries themselves go through the `execute` tool of the TRES Finance MCP connector, which is a stated requirement. These conditions are set out in `tres-rollup-review`, the rollup impact skill in the TRES Finance plugin for Claude Code.